A workforce planner for a contact center wants to know how Zendesk pictures the future split between software and staff. Zendesk calls its long-term goal an Autonomous Service Workforce. In that picture, AI handles 80% or more of customer and employee requests, and people handle the rest with help from AI. The 80% is a goal and not a reported result, and it covers requests from employees as well as customers. Zendesk's customers already create custom agents, running on Claude, for service work specific to their business. As its next step at the time of Anthropic's case study, Zendesk planned to offer more specialized agents built for specific industries and types of work.